Delivering to an outside workspace raises a follow-up question in Anthropic's Small Business plugin. For Notion pages, which require the Notion connector, the question is where in the workspace they should go. For Canva Docs, which require the Canva connector, it is which brand kit to apply, or none. With Canva connected, Claude is told to run `list-brand-kits` and ask a single time; otherwise the question falls to whichever skill first delivers to Canva. The brand-style skill sets out these rules.